Bugs in toml 0.10.2 were to be carried into the TypeScript port unchanged: the parity comparison expects the defective output, each site is tagged `BUG(port): <repro>`, and repairs come only after parity. Likewise, an index access that could raise `IndexError` in Python may not quietly yield `undefined`; it needs a bounds check that throws, or else a marker. These two rules lead the 10 post-stress-test changes drawn from `diff-report.md` and logged as amendment A2 in `examples/run1-toml/RULEBOOK.md` of anthropics/code-migration-kit-with-claude-code.